Are any workers still checking the queue? For a self-hosted Claude Managed Agents environment (beta), the answer is a count of the workers that polled during the past 30 seconds, and a value of 0 means none did. Base your liveness alerts on this number. It arrives in the response of `GET /v1/environments/{environment_id}/work/stats` under the name `workers_polling`.